**`ant` CLI and client SDK: the version that EFS samples need**

The `ant` CLI and the Claude client SDK both have to be on their latest version for certain Enterprise Frontier Safeguards (EFS) samples. The samples concerned are those for the eligibility list and for marking customers. For a platform that offers EFS to its customers, making sure that whichever tool it uses is current comes first in troubleshooting.